**Q: Once I've chosen my samples in the bio-research plugin's GEO/SRA workflow, what happens between that and the actual nf-core run?**

Two stages follow in the nextflow-development skill's GEO/SRA workflow, found in Anthropic's knowledge-work-plugins repository. First the FASTQ files are downloaded with parallel transfers and auto-resume; in the workflow's 12-sample illustration this means 24 files, an R1 and an R2 read file per sample. Next a samplesheet is generated, which maps the SRR accessions to their files, pairs the R1 and R2 reads, and assigns conditions. At that point data acquisition ends and nf-core pipeline execution takes over, continuing with Step 1 of the skill's main workflow.